**Q: What kinds of things does the prompt in Claude's memory import pull out of my old assistant? Do I have to use it word for word?**

Anthropic's recommended export prompt, which you run in your previous AI service, asks it to cover six areas:

- instructions on how to respond (tone, format, style, "always do X", "never do Y")
- personal details such as name, location, job, family and interests
- projects, goals and recurring topics
- tools, languages and frameworks you use
- preferences and corrections you've made
- any other stored context

You don't have to use it unchanged. You can customize the prompt to exclude sensitive information before importing into Claude. Claude's memory focuses on work-related topics, so it may not retain personal details unrelated to work.